**Q: We've written a few custom subagents for our repo. If I start a session at claude.ai/code, do I need to register them somewhere, or can Claude just use them?**

No registration is needed in a regular Claude Code cloud session. Subagent definitions kept in the repository's `.claude/agents/` directory are loaded automatically. Claude starts subagents through the Agent tool, handing research or parallel tasks to a separate context window so the main conversation carries less material. The exception is projects, where Claude starts and tracks many cloud sessions for one body of work. Inside a project, whether your repository's subagents load varies by thread, so confirm which threads pick them up before relying on them there.